A museum wants an agent to write an audio-tour script for a new exhibit, and the curators already keep a checklist of what a good script contains. The developer had planned a loop of follow-up chat messages to push the agent toward that checklist.

Claude Managed Agents (beta) offers a more direct route, the `user.define_outcome` event, which states a goal for the session. It has three fields besides `type`. The `description` says what to produce, the `rubric` supplies the criteria, and `max_iterations` sets the number of iterations allowed:

```json
{
  "type": "user.define_outcome",
  "description": "Write an audio-tour script for the ceramics exhibit",
  "rubric": { "type": "file", "file_id": "file_01..." },
  "max_iterations": 4
}
```

Here the curators' checklist is referenced as a file by its ID. The `rubric` cannot be left out, while `max_iterations` falls back to 3 when omitted and goes no higher than 20.